**Q: Besides the token, our inference requests need a routing header. Can the Claude Desktop on 3P credential helper return one? And what happens if `inferenceCustomHeaders` already sets the same header?**

It can. A credential helper is the executable that prints the inference token for Claude Desktop on 3P. When it also needs to supply request headers, have it print a JSON object to stdout in place of the bare token:

```json
{ "token": "...", "headers": { "X-Org-Route": "prod" } }
```

Claude Desktop merges the entries in `headers` over `inferenceCustomHeaders`. On a conflict the helper's value wins, so if both define `X-Org-Route`, the value `prod` printed by the helper is used. The JSON object must be the only thing on stdout, and the exit code must be `0`.